**Q: Last I checked, I thought Claude Enterprise admin calls meant raw HTTP and an `sk-ant-admin` key. Still true?**

Neither holds. Current SDK releases expose these endpoints under `client.beta.organization`, and Claude Enterprise (claude.ai) organizations call them with a scoped key that the primary owner creates in claude.ai with the matching scopes. You get members, invites, and usage and cost analytics (beta, with a `read:analytics` key), plus the Enterprise-only endpoints:

- groups and group members, read and write (`.rbac_groups`)
- custom roles, read only, using the `read:members` scope (`.rbac_roles`)
- spend limits (`.spend_limits`)
- the Claude Enterprise Analytics API (`.analytics`)

Spend limits have one exception to being Enterprise-only: an early-access preview lets some Claude Console organizations manage them with their admin credential.